Enabling SharedArrayBuffer (JavaScript shared memory) for a Zoom Meeting SDK Web app calls for the headers `Cross-Origin-Opener-Policy: same-origin` and `Cross-Origin-Embedder-Policy: require-corp`, and each host has its own file for them. Anthropic's knowledge-work-plugins Zoom plugin places them under the path `/*` in a `_headers` file in the publish directory on Netlify. On Google App Engine, they go under a handler's `http_headers` in `app.yaml`:

```yaml
handlers:
  - url: /.*
    static_files: index.html
    upload: index.html
    http_headers:
      Cross-Origin-Opener-Policy: same-origin
      Cross-Origin-Embedder-Policy: require-corp
```